How wide should the door be? A ski resort's developer has one snow-report writer calling the Claude API today, and three sibling jobs in the `inference` namespace may follow next season. All of them carry SPIFFE IDs, the identity URIs that SPIRE assigns.

The setting is `subject_prefix`, in the `match` block of the Workload Identity Federation rule. Anthropic's guidance is to choose the narrowest scope that fits the use case. For the single writer, that means the full SPIFFE ID with no trailing `*`:

```json
"subject_prefix": "spiffe://prod.example.com/ns/inference/sa/worker"
```

A path prefix covers all workloads registered under the namespace:

```json
"subject_prefix": "spiffe://prod.example.com/ns/inference/*"
```

The second form is appropriate only if every workload under that path should map to the same Anthropic service account. Until the sibling jobs exist and share that need, the developer keeps the exact ID, alongside an `audience` value in the same block.